Block type, not position, tells you what each piece of a Claude Sonnet 5.5 response contains. Under adaptive thinking the first block may be a `thinking` block, and with the default `display: "omitted"` its `thinking` field is empty. Under `between_tools`, which skips up-front thinking, the first block may be a progress-update `thinking` block. Claude API client code should branch on each block's type and never presume that the opening block is text.